**Q: Is cache diagnostics still beta-only in the Anthropic Ruby SDK? I'd like to use it from the regular Messages types.**

It is no longer beta. Version 1.74.0 (2026-09-28) of the Anthropic Ruby SDK made cache diagnostics generally available, exposed as `diagnostics` on both `MessageCreateParams` (the request parameters) and `Message` (the response object). Move to 1.74.0 or later to find it on those types.

That release made two other additions you may run into. It added a new thinking type named `between_tools`, and it added typed event type values to the filter used when listing Managed Agents events.